Plan for two keys if a Claude Platform workspace will store data in your own bucket and also encrypt data under a key you hold. One key must not serve in both places. The first comes into being alongside the bucket and roles and encrypts the bucket, and it is known as the bucket's key. The second is made in AWS KMS, Google Cloud KMS or Azure Key Vault and is the only one attached to the workspace. That second key is the customer-managed key (CMEK).